**Confirming the TRES session before a contact import**

Before any contacts file is parsed, a TRES Finance import needs to know that the session is live and which organization it belongs to. A call to `get_viewer`, made without arguments, answers both questions, and it is Step 1 of the tres-import-contacts skill in the TRES Finance plugin for Claude Code. All of that skill's GraphQL queries and mutations run through the `execute` tool of the `user-tres-finance` MCP server.